Will the Messages API cut Claude off at 64,000 tokens if a request names that figure as the allowance for an agentic loop? It will not. The figure is guidance that a supported model such as Claude Opus 5.6 paces itself against, and the model might occasionally run past it to complete an action in progress. This advisory number is the task budget, a beta setting placed at `output_config.task_budget` and enabled by the `task-budgets-2026-03-13` header. A hard per-request ceiling comes from `max_tokens`. In Python, the argument looks like this:

```python
output_config={"task_budget": {"type": "tokens", "total": 64000}}
```